**Won't flipping orchestration mode mid-session wreck my prompt cache?**

*I run long Claude API sessions, and I'm wary of anything that changes instructions halfway through.*

Built the way Anthropic's example builds it, the cached prefix stays intact. Orchestration mode, the session switch that makes parallel subagent fan-out the default, is toggled with mid-conversation system messages: one announces that the mode is active and another announces that it has ended. The top-level `system` field is never edited. The Python example defines a single general prompt:

```python
SYSTEM_PROMPT = (
    "You are a helpful general-purpose agent. Answer the user's request directly."
)
```

One condition applies. Mid-conversation system messages work only on the models and platforms that support them, so confirm that yours does before you adopt this design.